**Never made a request to Claude from code. Which part of the Claude Academy API course do I start with?**

Begin with "Accessing Claude with the API", the part of "Building with the Claude API" that teaches the fundamentals. It covers five topics: API authentication, basic requests, conversation management, system prompts and structured output generation. For someone who has never sent a request, authentication and basic requests address the immediate problem, and the other three topics deal with handling conversations and shaping what Claude returns. Have an Anthropic API key ready, because the course lists one as a prerequisite along with Python proficiency and basic JSON knowledge. Claude Academy has flagged the course as retiring soon.